**Incidentally collected personal data is not linked to individuals**

Incidentally collected personal data means personal data that turns up in Anthropic's training data even though Anthropic was not looking for information about particular people. If Anthropic collects personal data in this way while gathering material to train models such as Claude, it does not link that data to a specific individual. This is one reason Anthropic's ability to identify one person's information in response to a privacy rights request is limited.